`client.messages.batches.cancel()` is the Anthropic Python SDK method that cancels a Message Batch, a group of Messages API requests that the Claude API processes asynchronously. It takes the batch ID as its argument and returns the batch object. On that returned object, `processing_status` reads `"canceling"`.

```python
cancelled = client.messages.batches.cancel(message_batch.id)
print(f"Status: {cancelled.processing_status}")  # "canceling"
```

Here `message_batch` is the object that `client.messages.batches.create()` returned earlier.